**Telling a Managed Agents session yes or no on a tool call**

Once a person or a rule has decided whether a pending tool call may proceed, the Claude Managed Agents session has to receive that verdict as an event. The message needs two values: which call it concerns, taken from the waiting event's `id`, and the decision, `"allow"` or `"deny"`. The event type that carries them is `user.tool_confirmation`. A refusal sent from Python, where `call` is the waiting tool-use event, looks like this:

```python
client.beta.sessions.events.send(
    session.id,
    events=[{"type": "user.tool_confirmation", "tool_use_id": call.id, "result": "deny"}],
)
```